**`--checkout-hook-timeout-min` on the Claude Code self-hosted runner**

`--checkout-hook-timeout-min` controls how long a checkout hook may run on Claude Code's self-hosted runner. Claude Code 2.1.307 (October 21, 2026) changed the runner so that, by default, checkout hooks are stopped after 30 minutes, and a stopped hook fails the session's setup. For a hook that needs more time, there are two options: raise the flag's value, or set it to `0`.